Finding a document in Lucidchart or Lucidspark, listing documents, fetching content or summarizing it are all covered by a single skill in Claude's Lucid plugin. The same skill applies to creating and editing diagrams, to export, sharing and comments, and to work that involves a Lucid ID or URL. In the plugin's Claude marketplace listing, this skill is simply called `lucid`.